`HTTPS_PROXY` is the environment variable that gives a forward proxy's address to the setup component and the tunnel client of a Claude Enterprise MCP tunnel. Its value starts with `http://`. Don't set `HTTP_PROXY`. You need no `NO_PROXY` either, because only connections to Anthropic use the forward proxy. In Docker Compose form, the setting looks like this:

```yaml
HTTPS_PROXY: http://proxy.example.corp:3128
```